**Which folder does a custom Claude Code output style go in?**

*Wrote my style file. Where do I save it?*

Pick one of three levels for the Markdown file that holds your custom output style, the instructions that set Claude's role, tone, and response format. The user level is `~/.claude/output-styles`. The project level is `.claude/output-styles`. The managed policy level is `.claude/output-styles` inside the managed settings directory. Plugins offer another route, since a plugin can ship output styles in an `output-styles/` directory. In the terminal, Claude Code reads style files when it starts, so restart a running session after saving a new one.